Consider an agent whose report-generation tool runs for a long while. On some Claude models, the application can reply to that tool call immediately and send the finished output later. Rejection remains possible even on those models: a call that can't be async may be refused, and so may a request from an organization with HIPAA readiness enabled. This pattern is called async tools, and the Models API marks supporting models through `async_tools.supported` under `capabilities`.